**Message Batches for organizations limited to billing customers**

Message Batches are unavailable to an organization that Anthropic has limited to billing customers. In Claude Platform linked billing (beta), that limit means the organization can't pay for Claude API requests itself, so its requests have to bill a customer. When such an organization tries to create a batch, the Claude API returns a 403 `permission_error` with no error code.